Priyanka, a doctoral student who writes her analysis scripts with Claude Code, got used to having another model offer input while she worked. When she learns that this help will be switched off in January, she wonders why Anthropic would retire something she found reassuring.

Anthropic gave its reason in a changelog entry dated December 21, 2026, which announced that the experimental advisor in Claude Code would turn off starting January 5, 2027 for use through Anthropic's own API and apps, except Claude Enterprise in AWS Marketplace. The entry says: "Models have become much more capable since we introduced the advisor, so most tasks no longer need a second model's input."

The claim is Anthropic's, and it concerns most tasks rather than all of them. For a script where Priyanka still wants a stronger model's view, Anthropic said she can ask Claude to use a subagent with that model.